`type: "coordinator"` marks a Managed Agents `multiagent` configuration built around an `agents` roster. Agent references (`type: "agent"`, `id`, integer `version`) are agents the coordinator may spawn as session threads, each resolved to a specific version. Advisor entries (`type: "advisor"`, `model`) name a model that the session's primary thread may consult mid-turn. The Claude API returns this shape from `POST /v1/agents` (beta, `anthropic-beta: managed-agents-2026-04-01`).

```json
{
  "type": "coordinator",
  "agents": [
    {"type": "agent", "id": "<agent id>", "version": 1},
    {"type": "advisor", "model": "<advisor model id>"}
  ]
}
```